**Structured output after upgrading the `anthropic` Python SDK to 1.x**

Structured output means asking Claude to answer in a shape that a JSON schema describes. Version 1.x of the `anthropic` Python SDK changes where that schema is passed, and the right call depends on what you hold and whether you want streaming.

*A raw schema dict.* In 0.x, `client.beta.messages.create()` took the dict as `output_format`. In 1.x the same dict sits under the `format` key of `output_config`:

```python
# 0.x
client.beta.messages.create(..., output_format={"type": "json_schema", "schema": Order.model_json_schema()})

# 1.x
client.beta.messages.create(..., output_config={"format": {"type": "json_schema", "schema": Order.model_json_schema()}})
```

*A Pydantic class.* In the code above, `Order` is a Pydantic model that is turned into a schema by hand. When such a class exists, handing it to the parse helper is usually the better choice:

```python
client.beta.messages.parse(..., output_format=Order)
```

*A streamed response.* Neither `messages.parse()` nor `beta.messages.parse()` has a `stream` argument in 1.x, and `stream=True` never streamed even when 0.x accepted it. Calls that passed `stream=False` only lose the argument. Calls that passed `stream=True` belong on the `messages.stream()` helper, which handles the same structured-output types:

```python
with client.messages.stream(..., output_format=Order) as stream:
    message = stream.get_final_message()
if message.stop_reason != "end_turn":
    raise RuntimeError(f"No structured output: {message.stop_reason}")
order = message.parsed_output
```

The final message carries the parsed object in `parsed_output`. The check on `stop_reason` comes first so that a response that ended for any reason other than `"end_turn"` raises an error and is never treated as an `Order`.